The `brand-review` skill in Anthropic's Marketing plugin has a set of legal and compliance flags marked "Always Checked". It tells Claude to raise them regardless of whether brand guidelines are configured. There are six: unsubstantiated claims, missing disclaimers, comparative claims, regulatory language, testimonial issues and copyright concerns. The skill is published in the GitHub repository anthropics/knowledge-work-plugins.